`AuthToken` in the Anthropic C# SDK v13 and `option.WithAuthToken` in the Go SDK v2 stay in place when a client needs a token for a gateway plus an API key for the Claude API behind it (API version `2026-10-21`). The key moves out of the credential setting and into an `X-Api-Key` header, set through `ExtraHeaders` in C# and `option.WithHeader` in Go:

```go
client := anthropic.NewClient(
	option.WithAuthToken(gatewayToken),
	option.WithHeader("X-Api-Key", apiKey),
)
```

In either language, the gateway must drop its `Authorization` header before forwarding, because the Claude API expects one credential per request.